"JPMorganChase expands Claude Code to more employees across the firm," an Anthropic article dated November 9, 2026, said that knowledge work with Claude was already underway at JPMorganChase. It observed that much of the product development lifecycle happens outside the code, and it listed four such activities: research, requirements, design and planning.